The `cold-start-interview` skill in the litigation-legal plugin (Anthropic's claude-for-legal repository) writes a practice profile, a `CLAUDE.md` file of the user's setup answers, and lists four ways to change or reuse it. The first is editing the file directly for a quick change. The other three are flags on the command:

```
/litigation-legal:cold-start-interview --redo
/litigation-legal:cold-start-interview --new-matter
/litigation-legal:cold-start-interview --check-integrations
```

`--redo` runs a full re-interview. `--new-matter` reuses the practice profile on a new matter and is meant for firm-associate and solo users. `--check-integrations` re-checks what is connected.